# Worked example: moving Ubuntu workstations from the standard Claude Desktop package to the offline one

An administrator manages Ubuntu 24.04 workstations that run the standard package of Claude Desktop on third-party (3P). The network is about to block `downloads.claude.ai`, so the machines need the offline package, which has the VM workspace bundle and the Claude CLI binary built in.

No uninstall is required. On Linux either package installs over the other, and each user's conversations and settings remain in `~/.config/Claude-3p`.

**Choosing a version.** She picks an offline package whose version equals or exceeds the installed one.

**Installing.** She follows the offline install steps: deliver the configuration, download the `.deb`, check its signature, and install it, followed by the `kvm` group step and the final checks.

```bash
sudo apt install ./claude-desktop-offline.deb
```

**Removing Anthropic's apt repository.** Left in place, it keeps `apt` contacting `downloads.claude.ai`.

```bash
sudo rm -f /etc/apt/sources.list.d/claude-desktop.list /etc/apt/sources.list.d/claude-desktop.sources /etc/apt/sources.list.d/claude-desktop-updates.sources
```

**Planning later releases.** The offline package adds no Anthropic repository, so new versions arrive only when she delivers them, either by running the install steps again or by serving the package from an apt repository she operates. She chooses the repository.

One group of workstations is staying on the standard package. She therefore puts the offline package in a dedicated repository and not in the shared one that all machines use. Any standard-package device able to reach the repository would have its package replaced by `apt` with the same or a newer offline version.